The `stream` variable in the Java reconnect pattern for Claude Managed Agents (beta) is created early and consumed late. `streamStreaming(session.id())` opens it in a try-with-resources header. It then stays open and buffers while past events are listed inside the block, and iteration begins after the listing is done.

```java
try (var stream = client.beta().sessions().events().streamStreaming(session.id())) {
    for (var past : client.beta().sessions().events().list(session.id()).autoPager()) {
        // record the id of each past event
    }
    for (var event : stream) {
        // handle events not seen in the history
    }
}
```

Direct iteration over the stream requires Java SDK 3.3.0 or later.